Oleg inherited a product-recommendation notebook from a colleague who left. He needs to find where it talks to Claude and which model it calls before he changes anything.

The notebook copies the Claude Cookbook recipe "Retrieval-augmented generation using Pinecone" (February 18, 2024), which was written for the older claude-2.1 model using the `anthropic` Python SDK. One small helper makes every Claude call:

```python
import anthropic
client = anthropic.Anthropic(api_key=ANTHROPIC_API_KEY)

def get_completion(prompt):
    completion = client.completions.create(
        model="claude-2.1",
        prompt=prompt,
        max_tokens_to_sample=1024,
    )
    return completion.completion
```

The client is built from the API key. `client.completions.create` receives the model name, one prompt string and `max_tokens_to_sample=1024`, and the generated text is read from `completion.completion`. The recipe uses `get_completion` twice: once to produce search keywords from the question and once to answer it from the retrieved descriptions.